A background compaction loop (beta, Claude API) checks at the top of each turn whether the pending summary request has completed. If so, it swaps before sending that turn's request. In Python, `pending` is the request's `Future` and `sent` is how many messages it held:

```python
if pending is not None and pending.done():
    summary = pending.result()
    if summary.stop_reason == "compaction":
        history[:sent] = [{"role": "assistant", "content": summary.content}]
    pending = None
```

The slice replaces only the messages the request held, whereas the ordinary compaction loop replaces the whole history.